**`validateParams` in the email-agent demo**

`validateParams` checks an action's parameters against its template's `parameterSchema`, the JSON schema in the template's `config`. It belongs to the Actions Specification (v2) of the email-agent demo, a TypeScript example in the anthropics/claude-agent-sdk-demos repository where actions are one-click chat operations. All parameters are validated before execution. When `validation.valid` is false, the code returns a failed result that joins the validation errors into one message:

```typescript
const validation = validateParams(params, template.config.parameterSchema);
if (!validation.valid) {
  return {
    success: false,
    message: `Invalid parameters: ${validation.errors.join(", ")}`
  };
}
```